Hana administers Macs at a university lab. She switched on a setting meant to hold researchers to approved tool servers in Claude Code, but every server still connects.

She set the MCP allowlist lock in a managed settings file:

```json
{
  "allowManagedMcpServersOnly": true
}
```

A `true` in any admin source turns the lock on. Admin sources are remote settings, MDM or OS-level policies, and managed settings files. The lock blocks servers only when a managed source or parent settings supply an `allowedMcpServers` list, which requires Claude Code v2.1.273 or later. Parent settings are managed settings passed in by a host application such as Claude Desktop or an IDE extension.

Hana's fix is to add an `allowedMcpServers` list. While the lock is on, the managed list comes from the highest-ranked admin source that sets one, so a list in remote settings outranks a list in her file.